**Q: How many tools come with the Process Street integration for Claude, and what ground do they cover?**

The Process Street listing on the Claude marketplace shows 24 tools. They cover workflows, workflow runs, tasks, data sets, form fields, approvals and users. Grouped by subject, seven concern workflows and workflow runs (for example `listWorkflows` and `createWorkflowRun`), six concern tasks (such as `getTask` and `assignTask`), five concern data sets (such as `listDataSets`), and four concern form fields (such as `listFormFields`). The remaining two are `listApprovals` for approvals and `listUsers` for users, which brings the total to 24.